Customers upload whatever they have to a startup's document assistant, which runs on the Claude API. The on-call engineer is tired of late alerts caused by files that lack the headers his splitting code expects. He would accept slightly rougher pieces in exchange for a step that keeps working.

Size-based chunking with overlap is often the go-to choice for production RAG (Retrieval Augmented Generation) pipelines. It divides text into strings of equal length, and each chunk includes some characters from its neighbors for better context. It is simple, reliable and works with any document type, so unpredictable uploads need no particular format. The results may not be perfect, but the method consistently produces reasonable chunks that won't break the pipeline. He can replace the header-based splitter with a character-based one, starting for example from 150 characters per chunk and 20 characters of overlap.